The chain `list()`, `autoPager()`, `forEach` walks through Message Batches in the Claude Java SDK, where a batch is a group of Messages API requests processed asynchronously. `list()` is called on `client.messages().batches()`, `autoPager()` follows it, and `forEach` receives each batch in turn. Calling `id()` on that batch yields its ID, which the lambda below prints.

```java
client.messages().batches().list().autoPager().forEach(b -> System.out.println(b.id()));
```